A snowplow-dispatch dashboard has deployments in a commercial AWS region and in AWS GovCloud (US). In the commercial account, the developer got Claude Opus 5.6 working on Amazon Bedrock by turning on 30-day data retention, and he plans to repeat that in GovCloud.

The recipe doesn't carry over. In AWS GovCloud (US), Claude Opus 5.6 is available only with zero data retention, and only to customers who are eligible for Enterprise Frontier Safeguards. Eligibility is what counts: the customer does not set up Enterprise Frontier Safeguards to get this access.

His next action is a question and not a configuration change. He should ask the AWS account team whether the account can use Claude Opus 5.6 in AWS GovCloud (US), and schedule the GovCloud rollout once he has the answer.